A bootcamp graduate is adding video calls to a small property-viewing site. The function that shows a person's camera asks her to say how sharp the picture should be, and she has no layout requirements yet to guide the choice. She wants a sensible starting point.

The Zoom plugin, a partner-built Claude plugin in Anthropic's `knowledge-work-plugins` repository, answers this in its rendering guide for the Zoom Video SDK for Web. It names `VideoQuality.Video_360P`, the standard level with numeric value 2, as the recommended default for `attachVideo()`.

```javascript
const element = await stream.attachVideo(userId, VideoQuality.Video_360P);
```

The guide uses this level in its own basic examples: for one's own video, for remote participants who start their cameras, and for people already on video at join time. It sits in the middle of five levels, above `Video_90P` and `Video_180P` and below `Video_720P` and `Video_1080P`.